**Reviewing a PR: settings page has `<a href="/link-claude">`, handler replies 307. It lets logged-in users add Sign in with Claude. What should I flag?**

Flag the link and the status code, then check two more things. Sign in with Claude is in beta, and these rules cover adding it to an account that's already logged in:

- Replace the plain link with a `POST` form.
- Put the form under your cross-site request forgery (CSRF) protection, with a token tied to the session.
- Redirect from the form with status 302 or 303. A 307 sends the form's contents on.
- Look at the site's Content Security Policy. If it has a `form-action` directive, `https://auth.claude.com` has to be added to it.